# How to set up the Eval-Driven Agent Development workshop

Eval-Driven Agent Development is a hands-on workshop in the `eval-driven-agent-development` folder of the GitHub repository anthropics/cwc-workshops. Participants build an eval for a Claude Managed Agent that generates slide decks, then iterate the agent against it. The materials are not maintained and do not accept contributions. The folder's CLAUDE.md, a file of instructions for Claude, says what to do when a participant asks for setup.

**1. Check the prerequisites.** The workshop needs Node.js 22 or later, the `ant` CLI 1.6.0 or later, Docker, and `ANTHROPIC_API_KEY` set in the environment. The README offers these checks:

```bash
node --version    # should be v22.x or higher
ant --version
docker ps         # should not error
```

**2. Deal with anything missing.** Claude is told to offer to install missing tools. For Docker, it points the participant to the installation website.

**3. Start the image build early.** The grader uses a render image that holds LibreOffice in a container. Claude is told to launch this build as soon as possible in a subagent, so that the image is pre-built:

```bash
docker build -t cwc-pptx-render .
```

**4. Save the key.** Claude writes `ANTHROPIC_API_KEY` from the environment into a `.env` file, in case the terminal is reopened and loses the variable. If `.env` already holds a key, Claude leaves it as it is. The saved copy has a later use: according to CLAUDE.md, a resource that suddenly returns a 404 probably means Claude is running in a different terminal, and loading the key from `.env` is the remedy.

**5. Stop there.** The agent and environment resources are not deployed yet during this setup.